A risk analyst at a small investment firm is about to write the part of a project that loads large data files. She wants to scan the files lazily instead of reading everything at once, work with columnar file formats, and check that incoming tables have the columns she expects. She wonders whether a Claude plugin addresses those topics.

The Claude plugin marketplace on claude.com lists one called Pyvar Arch Data Ingestion, which is marked Anthropic verified. Its listing reads: "Arch: Polars lazy scan, PyArrow, Parquet, Arrow IPC, schema validation". Those five items line up with her needs: Polars lazy scan for the scanning, PyArrow, Parquet and Arrow IPC for the data formats, and schema validation for the checks.

The listing is at https://claude.com/marketplace/plugins/pyvar-arch-data-ingestion, and it includes a "View source" link to the plugin's source.